**Q: Does the Claude Cookbook moderation pipeline resend my whole policy to Claude for every ad? And what catches a badly translated rule?**

Policy reading is a separate stage called the compiler, and it runs once per policy change. In the guide "Content policy enforcement with Claude", Claude takes each clause of the written policy and turns it into JSON rules over the fields in your schema, which is the list of typed facts that can be known about a piece of content. A static validator checks the compiled rules, and the guide shows how to compile with a repair loop driven by that validator. The per-item work is different: one Claude call extracts the fields, and a rule engine with no model applies the compiled rules.